# Interview rubric: assessing experience with Claude Messages API streams

These four prompts suit a candidate who claims to have built a streaming agent on the Claude Messages API, where responses arrive as server-sent events. Each prompt lists what a strong answer contains.

**1. "How would you record output tokens for a streamed response?"**
Look for `message_delta`, the event that reports top-level changes to the final `Message`, such as `stop_reason: "end_turn"`. A strong candidate says that its `usage` counts are cumulative. A stream can contain more than one `message_delta`, so a proposal to add the counts together would overstate usage.

**2. "You receive this value in a `tool_use` block. What do you do with it?"**

```json
{"type": "input_json_delta", "partial_json": "{\"location\": \"San Fra"}
```

The candidate should recognize the `delta` of a `content_block_delta` event and explain that `partial_json` is only a fragment of a JSON string. Passing it to the tool as a completed input is the wrong answer.

**3. "Thinking is on and `display` is `"omitted"`. Is there anything in the `thinking` block to save?"**
There is. The last delta of each streamed `thinking` block is a `signature_delta`, under `"omitted"` as well as `"summarized"`, and its `signature` has to stay with the block.

**4. "The agent uses web search and a response stops with `pause_turn`. What next?"**
A good answer links this stop reason to server tools, of which web search is one, and resumes by sending the paused response back as-is in a subsequent request. Candidates who would rewrite or discard the response have missed the procedure.